It is 2 a.m., and a junior analyst on night shift has spent hours chasing one alert through five browser tabs, only to find that nothing was wrong. He wonders whether his team is unusually inefficient.

His experience matches how Anthropic's case study on Artemis, a cybersecurity startup building on Claude, describes traditional security workflows in general. Once a detection fires, hours of manual work follow. Analysts copy IP addresses into threat intelligence tools, pull cloud logs, and cross-reference across systems that are disconnected from one another. After all that effort, the case study says, most alerts turn out to be benign. It presents this manual investigation burden as part of the challenge that Artemis built its platform to address, alongside static rule sets that fall behind.